**Quick check before I add it: the D&B Risk Analytics plugin for Claude lists a tool for public filings, doesn't it?**

It does. `RAPublicFilingsTool` is one of the 24 tools on Dun & Bradstreet's D&B Risk Analytics listing in the Claude marketplace. The two entries that follow it in the list are `RAGovernmentIndicatorsTool` and `RASpecialEventsTool`, named for government indicators and special events. Like every other tool in the plugin, these three begin with "RA" and end with "Tool". `RASpecialEventsTool` is a different entry from `RAScreeningEventsTool`, which the plugin lists separately despite the similar name.